`type: "tool_call"` identifies the Inference hooks request that puts Claude's tool calls before a Claude Enterprise organization's AI security server. Anthropic sends one such tool call frame listing the calls, and the server's single verdict covers the whole list; allowing some calls while denying others isn't possible. Delivery matches the prompt frame, the request carrying the conversation transcript: the same endpoint, the same headers and signature, and the same top-level fields.